Every morning a production supervisor reads the day's numbers, which come from files exported out of NetSuite. He wants to know where the figures came from, and he does not want a daily reminder to hook something up.

The Claude for Manufacturing plugin handles this through the plant profile that onboarding writes. If its `### Systems` section lists NetSuite as `file`, the shared reply rules have a skill working from those exports say so, for example "NetSuite: from the export, per your profile". The skill does not tell him the system "needs authorising", and it does not give connector setup steps, since working from files was the plant's recorded decision. The one exception is when the supervisor himself asks how to connect the system.